**Q: New to this: in Claude Code's tool permission telemetry, how can I tell a one-off approval from someone approving for good, or from a hook deciding?**

Read the `source` attribute on the `claude_code.tool_decision` OpenTelemetry event.

`"user_permanent"` means the user picked a "Yes, and don't ask again" option at a permission prompt, which saves an allow rule to their personal settings. `"user_temporary"` means they picked "Yes" for a one-time approval, or an option granting access for the rest of the session on a file edit or read prompt. Both count as accepts. `"hook"` means a `PreToolUse` or `PermissionRequest` hook returned the decision.

In Agent SDK and non-interactive `-p` sessions, the two user values can also come from a matched saved rule or session grant.